A request for mobile native wrappers around Zoom Virtual Agent web chat should send Claude to an Android or iOS sub-skill, while a request limited to a website bot embed and campaign controls should keep Claude on the web sub-skill. This split among three platform sub-skills (web, android and ios) is defined in the Zoom plugin, a partner-built Claude plugin in anthropics/knowledge-work-plugins on GitHub, by its skill named `build-zoom-virtual-agent`.